Moving a Claude workload from one platform to another can change whether its faster output option exists. Claude Opus 5.6, for instance, can run at higher output tokens per second on both Google Cloud platforms but is not listed for that on the Claude API. Changing APIs matters as well: on the Claude API, Claude Fable 5.2 has the option through the Messages API and not through Managed Agents. The option is fast mode. It is limited to select models, and each combination of model, platform and API is available, in research preview, or not offered.